**Showing that each normative statement in an MCP SEP is accounted for**

Each normative statement in the Specification section of a Model Context Protocol (MCP) Specification Enhancement Proposal (SEP), meaning each MUST, MUST NOT, SHOULD and SHOULD NOT, has to be traceable when the SEP is Standards Track and affects observable protocol behavior. A statement points to the ID of a check, or it is recorded as a documented exclusion, with a tracking issue if a framework gap is the reason. That mapping is kept in the conformance repository in a file called `sep-NNNN.yaml`. The traceability format, along with the process for disputes, comes from SEP-2484.